The built-in browser in Claude Desktop changed in v6.28899.2 (2026-11-19) for organizations with zero data retention for Claude Code. In Code sessions at those organizations, Claude can't use claude.ai or artifact pages through the browser. The restriction has one stated exception: it doesn't apply to third-party deployments of Claude Desktop.